To tell hikers which campsites are free, a weekend-trip app needs Claude to check a park's reservation site. The site draws its calendar with JavaScript and shows nothing useful until someone picks a date and presses a button.

The browser use tool on Claude Platform is the one to consider here. It suits pages that need a real browser for JavaScript rendering, clicking or filling forms. The web fetch tool, which retrieves the text of webpages and PDFs, currently does not support sites rendered dynamically with JavaScript.

The two tools also divide the work differently. Web fetch is a server tool that the API runs during the request. Browser use is a client tool: the trip app drives the browser itself and hands page text or screenshots back to Claude as tool results.